A message edited for one Common Room enrollment does not stop at that enrollment: the edit stays on the contact record and is used again when the contact is enrolled later. A run built from a filter has no way to carry edits, and contacts lacking a saved edit get a message that RoomieAI, Common Room's message writer, composes when it is sent. Claude is told to state this to the seller by contact-actions, a skill in the partner-built Common Room plugin in Anthropic's knowledge-work-plugins repository.